"Learn to work agentically" is part of the Claude Academy course AI Fluency for Scientists (beta). It explains a limit of chat: the user directs every step, so the AI saves time only while the user is there. Working agentically means handing over a whole workflow and knowing whether the result can be trusted. Learners leave with a tested skill that does part of their work the way they would, and an agent that reports on their field every week.